Marisol, a backend developer at a freight company, runs Claude Code through her team's LLM gateway with telemetry off. After an update, auto mode began stopping to ask about some tool calls and denying others.

Claude Code 2.1.319 (November 6, 2026) changed this on purpose. With telemetry or feature flags off, including behind LLM gateways, calls that auto mode's server-side check can't check are asked about or denied. They no longer fall back to the classifier built into Claude Code.

If Marisol wants to keep using the built-in classifier, she sets one environment variable:

```bash
export CLAUDE_CODE_AUTO_MODE_SERVER=0
claude
```

Her colleagues who use Claude Code on Bedrock, Vertex or Foundry have nothing to set, because the release left auto mode unchanged on those platforms.